Oskar manages operations for a regional bakery chain. He watched an accountant friend check a revenue recognition workbook with an AI sidebar and assumed it was only for that specialty. His own trouble is a sprawling sales forecast whose tabs no longer agree and which needs new calculations added.

Claude in Excel fits his file too. Validating an ASC 606 revenue model is only one use case. The same approach works for any multi-sheet model where someone needs to understand the structure, catch problems or extend what is already built, including budgets, forecasts and audit workpapers. Oskar installs Claude in Excel from Microsoft AppSource, opens the forecast, and starts with "Walk me through this model." He then chooses among the issues Claude surfaces, confirms each fix, and describes the columns or charts he wants added.